**Supplying a search key in Claude Desktop on 3P**

A helper script is how an administrator provides the search key for bundled web search in Claude Desktop on third-party (3P) deployments. The key has to come from the administrator because users never sign in to this server, whereas the bundled Microsoft 365 and GitHub servers have each user sign in from the app. The server in question is the built-in web search server, named by the `server` value `websearch` in a `managedMcpServers` entry.